SEP-414, a Model Context Protocol (MCP) proposal created on 2025-04-25, lists reference implementations that already carried OpenTelemetry trace context in the `_meta` field. Two are MCP SDK efforts: the C# SDK instrumentation and the Python SDK instrumentation. The list also includes OpenInference MCP instrumentation, in both a Python version and a TypeScript version, along with Envoy AI Gateway, Logfire and ToolHive.